**How does a lookalike search work in the Common Room plugin? I'd like to name my best customer and get similar companies back.**

For a request like "find companies like [X]", the Common Room prospect skill has Claude research the reference company before searching for anything else. Claude looks it up in Common Room first. If it isn't there, Claude finds it in Prospector, and web search is used only if Prospector returns nothing.

From what it finds, Claude extracts five attributes: industry, employee range, tech stack, funding stage and geography. The skill tells Claude to propose these as filter criteria and have you confirm which ones matter before running the search, so you could keep industry and tech stack and drop geography.